**Question: We have shared middleware that pulls one signature header, `X-Webhook-Signature`, and compares an HMAC. Deliveries for Managed Agents are HMAC-signed too, so it should drop right in?**

The HMAC part is true, but the middleware targets the wrong wire format. Every Managed Agents webhook delivery carries three headers: `webhook-id`, `webhook-timestamp` and `webhook-signature`. A lone `X-Webhook-Signature` header is not what Anthropic sends, so a check built on it doesn't match these requests.

Skip the middleware for this route and avoid patching it by hand. Pass the headers through untouched to the SDK's beta verifier, along with the raw body. With the Python SDK and Flask:

```python
event = client.beta.webhooks.unwrap(
    request.get_data(as_text=True),
    headers=dict(request.headers),
)
```

That call verifies the signature, rejects payloads older than about 5 minutes, and returns the parsed event.